A program manager, Nkechi, wants to see who on her staff uses Claude for Government most and at which hours, along with the cost. Before asking an owner for access, she wants to know exactly what her analyst's script would receive.

The fit is an admin API key, a read-only credential for scripts, created in the organization admin portal with **Usage and cost reports** selected. That choice is for the Analytics API and needs the **Analytics API** setting on. Such a key can read each member's usage and estimated cost, broken down by the hour, together with the member's name and email address. The data therefore identifies individual people.

It doesn't show what those people worked on. The Analytics API returns no conversation content, no files, and nothing that users type into Claude, and the same is true of the Compliance API.